# How to name, mirror, read and delete sessions in the Claude Agent SDK for TypeScript

These steps cover the life of a session in the Claude Agent SDK for TypeScript, with the version that each feature needs.

1. **Name the session.** Pass `title` to `query()` (0.2.113 and later). The session takes that title and auto-generation is skipped.

   ```ts
   const options = { title: "Nightly dependency audit" };
   ```

   When you leave titles automatic, note that since 0.2.110 their generation respects `CLAUDE_CODE_DISABLE_NONESSENTIAL_TRAFFIC` and `CLAUDE_CODE_DISABLE_TERMINAL_TITLE`.

2. **Mirror the transcript.** Use the `sessionStore` option, which 0.2.113 introduced as alpha on `query()` and the session helpers, to copy session transcripts to external storage. The types involved are `SessionStore`, `SessionKey` and `SessionStoreEntry`, and `InMemorySessionStore` is the reference implementation.

3. **Bring older sessions along.** `importSessionToStore()` migrates existing sessions into a store.

4. **Watch for failed writes.** When a `sessionStore.append()` batch fails, the SDK emits an `SDKMirrorErrorMessage`, a member of the `SDKMessage` union with `subtype: 'mirror_error'`. Version 0.2.119 added up to 3 retries with short backoff before the batch is dropped and the message is emitted.

5. **Read the history back.** `getSessionMessages()` gained `includeSystemMessages` in 0.2.89 for including system messages. The same release added `listSubagents()` and `getSubagentMessages()`, which retrieve the conversation history of a session's subagents.

6. **Delete the session.** `deleteSession()`, new in 0.2.113, removes a session from disk or from a `SessionStore`. Since 0.3.352, the error it throws for a missing session carries `code: 'SESSION_NOT_FOUND'`.